**Q: How few breakpoints can I spend on caching a whole tool list with Claude?**

One is enough. With prompt caching in the Claude Messages API, `cache_control` on the last definition in the `tools` array caches every tool definition in that array. The tools up to and including the marked one are cached as a single prefix, so the earlier entries need no marker. A request has four breakpoints in total, which leaves three for content such as instructions, documents and conversation history. Here both tools are cached by the marker on `get_document`:

```json
{
  "tools": [
    {
      "name": "search_documents",
      "description": "Search through the knowledge base",
      "input_schema": {
        "type": "object",
        "properties": { "query": { "type": "string" } },
        "required": ["query"]
      }
    },
    {
      "name": "get_document",
      "description": "Retrieve a specific document by ID",
      "input_schema": {
        "type": "object",
        "properties": { "doc_id": { "type": "string" } },
        "required": ["doc_id"]
      },
      "cache_control": { "type": "ephemeral" }
    }
  ]
}
```